**Q: How does the gateway know which model a Claude Code request is for? Do I set that up somewhere?**

Claude Code sends a model name, such as `claude-sonnet-4-6`, in each request. Your LLM gateway, which forwards those requests to the provider, must map every name that developers use to an upstream model. In most gateway products the mapping is a model list or routing table in the gateway's own configuration, so that is where you set it up.

Cover each name Claude Code will request, including its background model. A prefix or catch-all rule can route a name to a different model than you expect, so check the gateway's logs to confirm which model answered a test request.